Cross-File Consistency is a part of the initiating-coverage skill's quality checklist in Anthropic's anthropics/financial-services repository, and it is marked critical: "Numbers must match EXACTLY between DOCX and XLS". The items covered are revenue, EPS (earnings per share), margin percentages, valuation numbers, the price target and all projected years. The stated verification method is a spot check of 10-15 key numbers between the DOCX report and the XLS financial model.